**New admin here. Whose plugins am I allowed to put in a Claude Tag Bundle with the API?**

Two sources qualify: plugins your organization owns and plugins Anthropic publishes. A plugin that belongs to an individual member is never eligible.

For a plugin from a marketplace that Anthropic publishes, there are further checks. Your organization must not have hidden that marketplace, and some of these plugins need a step in claude.ai first, either adding the marketplace or approving the plugin. Other conditions, such as content scanning and administrator settings, also apply. When an added plugin misses any condition, Update Bundle Plugins returns `400` with `plugin_not_available` and saves nothing. The Claude Tag API is in beta and restricted to Claude Enterprise organizations.